A museum audio-guide company has closed a touring exhibition. For two seasons, Claude wrote tour scripts from an uploaded folder of curator notes that was revised nine times. The developer assigned to clean up expects nine removals plus one for the folder itself.

That folder is a custom Agent Skill, an uploaded bundle of instructions, scripts and resources on the Claude API, and each revision is a version. One call is enough, because deleting a Skill also deletes all of its versions. With the Python SDK:

```python
client = anthropic.Anthropic()

client.skills.delete(skill_id="skill_01AbCdEfGhIjKlMnOpQrStUv")
```

If another product still pins one of those nine versions, that version goes away too. Custom Skills belong to the whole workspace, and any API key with access to that workspace can read, use and delete them, so the developer should ask who else relies on this Skill first.